Code that passes `top_p` and `temperature` together needed a change before pointing at the Opus model Anthropic launched on August 5, 2025, because that model allowed only one of the two to be specified. The model was Claude Opus 4.1, which built incrementally on Claude Opus 4 and brought enhanced capabilities along with performance improvements.